Claude Science, Claude's set of plugins and interactive viewers for research, is added on a computer and then also works in chats on a phone or tablet. The mobile support begins only after the plugins have been added. One part stays tied to the computer: exploring results in the interactive viewers requires opening the chat there rather than on a mobile device.